**Is there a way to drive Resolume Wire by just telling an AI assistant what I want? I'd rather not rely on some unofficial hack.**

Yes. The Claude marketplace on claude.com lists a plugin called the Resolume Wire MCP Server, and its purpose is to let you control Resolume Wire using natural language. You describe in ordinary words what you want done, and the assistant acts on Wire through the server. On your concern about unofficial tools, the marketplace listing calls it "the official Resolume MCP server." The listing page includes an "Add to Claude" button. It also states a version condition: the plugin requires Resolume Wire 7.26 or later.